**`--upgrade` and `GITHUB_TOKEN` for GitHub-hosted skills**

`--upgrade` releases the commit pin on a skill that `ant apply` (`ant` CLI 1.30.0 or later) fetched from GitHub. An agent file can reference such a skill with a URL in this form:

```text
https://github.com/<owner>/<repo>/tree/<branch>/<dir>
```

The command downloads that directory, uploads it to the Claude API, and stays on the commit it resolved until you run with the flag. `GITHUB_TOKEN` has to be set when the repository is private. One place to find such directories is Anthropic's open-source skills repository, github.com/anthropics/skills.